**We're on Claude Platform on AWS. I figured I'd just swap the hostname and keep my bearer API key for fetching a memory. Is that enough?**

The documented AWS request for the beta Retrieve a Memory endpoint changes more than the host. It signs with SigV4 using AWS credentials and names the workspace in a header:

```bash
curl https://aws-external-anthropic.$AWS_REGION.api.aws/v1/memory_stores/$MEMORY_STORE_ID/memories/$MEMORY_ID \
    -H 'anthropic-version: 2026-10-21' \
    -H 'anthropic-beta: agent-memory-2026-07-22' \
    --aws-sigv4 "aws:amz:$AWS_REGION:aws-external-anthropic" \
    --user "$AWS_ACCESS_KEY_ID:$AWS_SECRET_ACCESS_KEY" \
    -H "x-amz-security-token: $AWS_SESSION_TOKEN" \
    -H "anthropic-workspace-id: $ANTHROPIC_AWS_WORKSPACE_ID"
```

Your region appears twice, in the hostname and in the `--aws-sigv4` value. The access key pair goes to `--user`, and the session token goes in `x-amz-security-token`.